A mismatch between a subledger and its general ledger (GL) control account can start on either side or in the link between them. On the GL side, a manual journal entry or a reclassification may have no matching change in the subledger. From the other direction, subledger transactions may still be waiting to interface to the GL. Timing differences in batch posting, and system interface errors or failed postings, complete the list. These are the common causes given by the `reconciliation` skill in Anthropic's finance plugin, part of the anthropics/knowledge-work-plugins repository.